**Egress rules and running pods in a Claude Enterprise MCP tunnel**

An egress rule belongs to the egress policy, one of the `networkPolicy` values of a Claude Enterprise MCP tunnel on Kubernetes. A change to any `networkPolicy` value reaches the pods that are already running immediately. When the egress rule is wrong, those pods lose their connections before any rollout check takes place. Check a change of this kind before you apply it.